A chief operating officer at an architecture firm wants one picture for a leadership meeting. Her question is whether staff mostly trade messages with Claude, or hand it whole tasks where it runs code, works with files and returns finished work to review. That second kind of use is called agentic work.

The firm's Claude Enterprise owner can answer from the Analytics dashboard. Its Overview page carries a chart named "How agentic is their work?", which is in beta. The chart shows how agentic the work is across the organization, and it gives a wider view across products. The answer matters for budgeting because, depending on the task, agentic work can use more tokens than a quick chat, and pricing is usage-based. For a breakdown of each individual member's activity, the owner would turn to the Analytics API instead.